**Breakdown** is a tab on the **Analytics** page of the Claude government organization admin portal, where organization owners review how their organization uses Claude. It sits next to the **Overview** tab and is in beta. While **Overview** presents active users, usage over a chosen window, and tables such as **Top users**, the **Breakdown** tab reports usage and estimated spend grouped by member, product, or model.